**Our case settled, so the discovery deadline we logged is moot. I don't want to mark it complete since we never did the work. What's the right move?**

Close it instead. The `/deadlines` skill in the legal-clinic plugin (anthropics/claude-for-legal) has a `--close` mode for deadlines that no longer apply and will never be completed:

```
/deadlines --close [id]
```

A settled case is one of the situations the skill names, together with a withdrawn motion and a client who dropped the matter. Closing requires a `notes:` entry that explains why, so be ready to record that the case settled. The separate `--complete` mode is for work that was actually done and filed or submitted.